**My tests pass, but I want Claude Code to actually start the app and confirm the change works. Our startup steps are a bit odd, too. Possible?**

Two skills in Claude Code cover this. `/run` launches your project's app and drives it, so the change can be seen working in the real application rather than only inferred from a green test suite.

For the unusual startup, run `/run-skill-generator`. It writes a skill specific to your project that records how to build, launch, and drive the app starting from a clean environment. Both `/run` and `/verify` learn from that per-project skill.